A travel booking agent stamps the current time at the top of its system prompt on every request, and it never seems to benefit from prompt caching. Its developer asks which changes cost once and which keep costing.

Anthropic's October 2026 Messages API test looked at the request after each change, on Claude Fable 5.1, Claude Opus 5.5, Claude Sonnet 5.5, and Claude Haiku 5.5 with the 5-minute cache. After a mid-conversation system message, a top-level effort change, or 25 tokens added to the end of the system prompt, the next request read the new prefix, meaning the newly cached opening stretch of the prompt. Those changes paid for a rewrite at most once. A new status line at the front of the system prompt wrote everything again. Moving the timestamp to the end of the newest user turn keeps the cache readable.